# Claude Tag errors: questions about retrying

Claude Tag is set up in an admin console and used by mentioning `@Claude` in Slack. Some of its errors call for a second attempt, and others need something changed.

**Which messages should I simply retry?**
Reload the page for "Couldn't load Slack scopes. Reload the page to try again." Mention `@Claude` once more for "Couldn't check this channel just now". For "Something went wrong starting a session", retry before anything else and investigate if it keeps happening.

**Launch showed "Couldn't turn on personal connectors in channels. Try again." Did it complete?**
No. The launch is unfinished, so click **Launch Claude Tag** a second time.

**Why is Connect Claude account refused?**
When the browser page declines and Claude DMs "This workspace is connected to a different Claude organization", your Claude account and the Slack workspace's pairing point at different organizations. Use an account from the paired one. A browser signed in to another Claude account should be signed out at claude.ai first.

**What fixes "Claude Tag is unavailable because Routines aren't enabled for your organization…"?**
Look at **Scheduled tasks** under **Organization settings > Capabilities**. An admin turns the switch on if it is off, and then any person can mention `@Claude` again. In any other case, your account team is the contact.

**Can an admin clear "Claude isn't available for organizations with restricted compliance settings."?**
No setting removes it. This message, like "Claude in Slack is not available for your organization", appears when the paired organization has a restricted compliance configuration such as Zero Data Retention (ZDR), under which Claude Tag can't run. Contact your account team.